**Before we pick a model: which Claude versions won't accept a message list that ends on the assistant's turn?**

That technique is called prefill. In the Anthropic C# SDK it means the last item in `Messages` is an `AssistantMessageParam`. These models don't support it:

- Fable 5, 5.1 and 5.2
- Mythos 5, 5.1 and 5.2
- Opus 4.6 and later
- Sonnet 4.6 and later
- Claude Haiku 5.5

A Messages request with a trailing `AssistantMessageParam` sent to any of them returns a 400, so the call fails outright. If you choose a model from this list, remove the trailing assistant message and use structured outputs, set through `OutputConfig.Format`, in its place.